Grace maintains her company's inference gateway and is writing a runbook for the day Anthropic ends Claude Code's built-in safety check. She needs to predict what traffic and which refusals the help desk will see in Claude Desktop on 3P (third-party).

The `autoModeEnabled` key governs Auto mode, where Claude decides which actions need approval. Once the built-in check ends, where Auto mode is allowed, other modes can also send session details, such as folder paths and a user name, to the provider for browser actions. If a needed check in Auto mode gets no result, Code asks the user or refuses the action, while the Claude tab and scheduled tasks refuse.

Setting `autoModeEnabled` to `false` does not remove every check. The provider then still checks the Claude tab's Manual shell commands, except on older Bedrock models and on gateways with server-side checks off.